An agency is scoping a museum guide for visionOS and has to tell the client how settled each dependency is. One of them is the Swift package that lets the guide call Claude through Apple's framework, and the project manager has marked it as stable.

That label is wrong. Claude for Foundation Models has beta status on the Claude API. The package is built against the server-side language model API of Apple's Foundation Models framework, which arrived with the OS 27 betas, and its APIs might change while the beta lasts. For this project, that means building with Xcode 27 (beta) for visionOS 27 (also beta), and allowing time in the schedule to adjust Swift code if the package's interfaces shift before the guide is finished.